The "Export" button in Claude Design is in the upper right corner when you view a project. It offers five formats:

- Download as .zip
- Export as PDF
- Export as PPTX
- Export to Google Slides
- Export as standalone HTML

It can also send the design to Adobe Experience Manager, Adobe for Creativity, Adobe Journey Optimizer, Base44, Canva, Gamma, HubSpot, Hyperframes, Lovable, Miro, Netlify, Replit, v0, Vercel, and Wix. The right choice depends on whether you're collecting stakeholder feedback, handing off to engineering, or presenting to a group.